Hana manages procurement for a bakery chain and keeps dozens of supplier contracts in Box. Some days she has a question about one contract, other days about several at once, and occasionally she wants particular values such as renewal dates pulled out.

The Box connector for Claude lists five AI tools for this kind of work. Three answer questions and differ in scope: `ai_qa_single_file` for one file, `ai_qa_multi_file` for several files, and `ai_qa_hub` for a Box hub. Two extract information: `ai_extract_freeform` and `ai_extract_structured`, a freeform and a structured variant. Hana's question about one contract matches the single-file tool, her comparison matches the multi-file tool, and the renewal dates are an extraction job. Which of these tools she can use depends on her administrators, who manage tool availability.